**Q: Checking my understanding before I brief our PMs: the feature-risk-assessment skill in claude-for-legal isn't run on every feature, and it doesn't make the ship or no-ship call. Correct?**

Correct on both points. The feature-risk-assessment skill, part of the product-legal plugin in Anthropic's claude-for-legal repository, lists these among the things it does not do. It doesn't assess every feature, because most features get a launch review (the plugin's broader check of a launch) and nothing more. The full assessment is for an issue that needs deeper treatment than a line item.

It also doesn't make the decision. The skill frames the decision by laying out risks, options and a recommendation, and then someone with authority picks an option.